For a comic-book studio, one agent plans each issue and delegates to a dialogue writer and a continuity checker. The developer ties the planner's model requests to the United States and leaves the two helpers untouched, assuming a mix of set and unset locations is harmless.

Claude Managed Agents doesn't allow that mix. In a multiagent setup, the delegating agent is the coordinator and its helpers form the roster. They must be uniform in `inference_geo`, the pin in each agent's `model` object that fixes the geography serving model requests. Either the coordinator and every member carry one identical value, or all of them leave it unset.

The studio has two kinds of valid arrangement. It can give all three agents the same pin, `"us"` or `"global"`:

```json
{"id": "claude-opus-5-6", "inference_geo": "us"}
```

Or it can remove the planner's pin, so that all requests follow the workspace's default inference geo.